Claude Tag handles a request for an unavailable model without changing anything. If you ask in Slack for a model that isn't on your organization's list, Claude tells you that model isn't available, and the thread continues on the model it was already using. For example, a thread running on a Sonnet model stays on it after such a request. To find a model you can switch to, ask:

```text
@Claude what models can I use here?
```

Claude Tag is offered on Team and Enterprise plans, not on individual plans or third-party deployments.